**Q: A teammate told me the Claude API tool that explains prompt cache misses isn't a beta feature anymore. Is that correct?**

Yes, your teammate is right. The feature is called cache diagnostics, and Anthropic announced in its changelog that it is now out of beta on the Claude API. Its purpose is to show why a prompt cache missed, which it does by comparing consecutive requests and locating the point where the prompt prefix diverged. Cache diagnostics is still something you opt in to: you include the `diagnostics` object on a Messages request to use it.